**Three reasons a Google Cloud KMS key fails Anthropic's CMEK check**

For a customer-managed encryption key (CMEK) on Google Cloud KMS to pass verification, three things must hold. The key carries the organization label, set to your lowercase Anthropic organization ID. Its primary version is enabled, neither disabled nor destroyed. Finally, Anthropic's service account can receive its grant, which takes an exception where the organization policy called domain restricted sharing blocks it. You can inspect the grant with `get-iam-policy`:

```bash
gcloud kms keys get-iam-policy <your-key-name> --project=<your-project-id> --location=<region> --keyring=<your-keyring-name>
```